Inserting every received activity without a check will eventually write some of them twice. The cause is a retry: when a run against Anthropic's Compliance API fails partway and the client repeats its requests, the Activity Feed can re-deliver records that were saved before the failure. An integration has to tolerate those repeats and collapse them by comparing each activity's `id`. The delivery model responsible for this behavior is called at-least-once.